`AnthropicInvalidDataException` is the Anthropic C# SDK's signal that data doesn't fit the SDK's models. It covers JSON that won't deserialize, a failed `Validate()`, an absent required field, and a wire shape that a helper can't interpret. It derives from `AnthropicException`, and CLAUDE.md in anthropics/anthropic-sdk-csharp notes that it is the type the SDK's hand-written code throws most.